# A conversation about service accounts in an Anthropic organization

A new platform engineer and her mentor were looking at an entry in the Claude Console whose ID began with `svac_`.

**Engineer:** Whose account is this? I can't find an email address on it.

**Mentor:** It's a service account, so there is none. It's a named, non-human identity at the organization level, with no password and no Console login either. Our report generator acts as it when calling the Claude API. A federated token or a service account key can act as one.

**Engineer:** So it's an API key with a label.

**Mentor:** Not quite. A workspace API key *is* a credential. A service account *has* credentials. Each workload authenticates as a named service account, which makes it easier to audit which workloads acted as which account.

**Engineer:** Where does the report generator keep its secret?

**Mentor:** It uses Workload Identity Federation, so there's no static secret to mint, store in CI, rotate or leak. The workload presents a signed JWT from our identity provider. Anthropic checks that JWT against trust rules we configured in the Console and hands back a short-lived access token bound to the service account. That's only as strong as the identity provider signing the JWT, so we keep that provider's own controls in place.

**Engineer:** If the account is organization-level, can it work in every workspace?

**Mentor:** No. Every service account belongs to the organization's default workspace. For any other workspace, you add it as a member first.

**Engineer:** Could I skip that by using a service account key?

**Mentor:** The membership requirement covers federated tokens and also service account keys scoped to the organization.